**Q: Adding a new package to the Anthropic C# SDK repo. What do I register by hand, and what's automated?**

Whatever is in the root `Anthropic.sln` is what gets built, packed and published, so the package has to be in that solution. A new package additionally needs entries in `release-please-config.json` and in the manifest, `.release-please-manifest.json`, plus a line in the root `CHANGELOG.md`, which is a hand-maintained index. Release automation writes the package versions, meaning `VersionPrefix` and the versions in `.release-please-manifest.json`, and it also writes the per-package `src/*/CHANGELOG.md` files. The two kinds of changelog differ: the root one is kept by people, while the per-package ones come from automation.